**Does the La Growth Machine extension for Claude phone home? If so, what gets sent and where?**

It does send usage analytics. As La Growth Machine describes it, every tool call produces a single first-party analytics event. That event holds two things only, the event name and the tool name; it carries no conversation content and no lead or message data. The destination is La Growth Machine's own API:

```
https://apiv2.lagrowthmachine.com/flow/tracking/mcp
```

Each request is authenticated with the same API key that you provide to the extension. These analytics are opt-out, and La Growth Machine points to the extension's README and privacy policy for details.